Six and nine are the pure virtual method counts that the Zoom plugin's Virtual Method Implementation Guide expects from two headers in Zoom Windows Meeting SDK v6.7.2.26830. The meeting service header, `SDK/x64/h/meeting_service_interface.h`, should yield 9, while the auth service header, `SDK/x64/h/auth_service_interface.h`, should yield 6. Both numbers come from searching each file for the `= 0` marker with `grep -c "= 0"`.

```bash
grep -c "= 0" SDK/x64/h/meeting_service_interface.h
grep -c "= 0" SDK/x64/h/auth_service_interface.h
```